**Q: I'm writing my own search endpoint for Claude Desktop. Do I put a `{query}` placeholder in the URL?**

No. In Claude Desktop on third-party (3P), when the built-in `websearch` server has `provider: "custom"`, the app calls `customUrl` exactly as you wrote it and substitutes nothing into it. Every search arrives as an HTTP `POST` with `Content-Type: application/json`, and the search terms travel in the body:

```json
{"q": "<search terms>"}
```

The request also carries any headers from the entry's `headers` object and from `headersHelper`, the executable that prints your auth header. Write the endpoint to read `q` from the JSON body, and give `customUrl` a plain address such as `https://search.internal.example.com/v1/search`.